# Worked example: one hard question in a fast Claude Sonnet 5.5 chat

A programming help assistant built on the Claude API runs Claude Sonnet 5.5 at `low` effort, where effort is the setting that controls how much the model thinks. Partway through a long conversation, the user brings a difficult concurrency bug that deserves more thinking.

**The approach to avoid.** Sending the next request with a different top-level `effort` value invalidates the prompt cache.

**The approach to use.** Per-message effort, a beta feature, changes the level partway through a conversation and keeps the cache. The session proceeds like this:

| Step | Event | Level in effect |
|---|---|---|
| 1 | Quick questions and answers | `low` |
| 2 | Per-message change added before the hard problem | `high` |
| 3 | Claude answers the concurrency question | `high` |
| 4 | Per-message change added after the answer | `low` |
| 5 | Quick questions resume | `low` |

Step 4 is needed because a change isn't limited to one turn. It stays in force for every later turn until another change replaces it, so without step 4 the rest of the chat would run at `high`.

**Precondition on thinking.** The session must use adaptive thinking. If it sends `thinking: {"type": "between_tools"}`, the setting that runs Claude Sonnet 5.5 without up-front thinking, a per-message change to another level returns a 400 error.

**Precondition on output room.** The step 3 answer needs a `max_tokens` value that covers thinking plus reply. Claude Sonnet 5.5 counts thinking against that limit whether or not the thinking content is returned, and a limit sized for a no-thinking request can truncate the answer. Were this an agentic coding session, the recommended setup would be the model's maximum of 128,000 with a streamed response.